Aiko works alone on her laptop most days, while her business partner works only in a browser. She wonders whether reaching their agents from each place requires two different programs with different features.

Anthropic's MCP server quickstart for Claude Managed Agents (`managed-agents/mcp-server-typescript`) has one tool set and two transports, a transport being the channel over which a Claude client talks to the server. Three files divide the job:

- `src/tools.ts` registers the nine tools.
- `src/server.ts` wraps them in stdio, so Claude Desktop or Claude Code spawns the server as a subprocess.
- `src/server-http.ts` wraps them in Streamable HTTP, so claude.ai reaches the server over the network.

The quickstart says to pick one. Stdio suits Aiko in Claude Desktop or Claude Code, and Streamable HTTP is the route for her partner on claude.ai. The nine tools are the same either way.